**What the mcp-builder SDK v2 guide forbids in a v2 server**

The SDK v2 guide in Anthropic's mcp-builder skill lists patterns that a server on v2 of the Model Context Protocol (MCP) TypeScript SDK must not use. They are imports from `@modelcontextprotocol/sdk/...`; raw-shape schemas such as `inputSchema: { q: z.string() }`; Zod 3 or `zod/v3`; and hand-wired `StreamableHTTPServerTransport` instances. The last item concerns the factory, the function that builds the server: it must not return a shared `McpServer` instance, which the guide defines as one created at module scope and reused across HTTP requests.